**Q: When one of Shahboz Ibragimov's Nakama agents hits something that needs a next step, it pauses until he gets to it, correct?**

It doesn't wait for him. The Nakama is the agent fleet that Ibragimov, a business development representative on Anthropic's Japan team, described on October 16, 2026. Some items need follow-up, such as working out an upgrade path or a purchasing route, or escalating an issue to another team. For those, the agent posts the action item to the Nakama's Slack channel and tags Claude. Claude Tag, which is Claude set up as a member of the Slack workspace, then reads the thread, checks the rules and terms that apply, lays out the options and drafts what's needed. It tags Ibragimov when a step needs his review or sign-off.